**Cox Automotive and Its Data Foundation**

Cox Automotive is described in Anthropic's customer case study as the world's largest automotive services and technology provider. Its customers are car shoppers, auto manufacturers, dealers, lenders and fleets, and its brands include Autotrader, Kelley Blue Book, Manheim, vAuto, Dealertrack, NextGear Capital, CentralDispatch and FleetNet America. The solutions it builds for these groups draw on first-party data, meaning data the company gathers itself, and on 2.3 billion online interactions a year.

How that data is organized changed over the decade before the case study. Cox Automotive's data teams once worked in silos and concentrated mainly on vehicle valuations. They moved to building a centralized, governed data platform, which powers AI applications across all of the company's solutions.

Claude is used both on top of this foundation and inside it. On top, Cox Automotive uses Claude in Amazon Bedrock, the AWS service through which it reaches the models by API, to generate tailored content across its software portfolio. That content saves dealers and consumers time on marketing, vehicle merchandising and routine communications.

Inside the foundation, Claude supports internal data governance. The company's system begins with sparse metadata, the limited descriptive information attached to a dataset, and produces comprehensive descriptions of the datasets held in the enterprise data platform. Teams across Cox Automotive use these descriptions to understand and work with data assets more easily. The case study says this reduces friction and creates a flywheel effect for powering further AI applications.